An engineering director is tired of model comparisons from companies that work with only one model. She wants an opinion from someone who runs all the leading ones. Cursor fits that description. It is an AI coding agent for building professional software, and it supports every major frontier model alongside Cursor's own. Anthropic's customer story about Cursor, dated July 17, 2026, says this breadth makes the company "an unusually neutral judge of how each one actually performs." That characterization is Anthropic's, and it appears in a story about how Cursor evaluated Anthropic's Claude Fable 5. The engineer who maintains Cursor's scorecard of models is Nate Schmidt, who works on evals and model behavior.